**I'm pretty new to `Optional`. What does the code for printing why a Claude API request was refused look like in Java?**

It takes two levels of unwrapping. In the Claude Java SDK, `stopDetails()` is the outer `Optional`, and the category and explanation inside it are each an `Optional` of their own:

```java
response.stopDetails().ifPresent(details -> {
    details.category().ifPresent(category -> System.out.println("Category: " + category));
    details.explanation().ifPresent(explanation -> System.out.println("Explanation: " + explanation));
});
```

`.ifPresent(...)` runs its lambda only when a value exists. The outer call therefore does nothing on a response without stop details, and each inner call prints its field only if that field is there. The details accompany responses whose `stopReason()` equals `Optional.of(StopReason.REFUSAL)`.